**Decision guide: delivering an Okta token to an Anthropic client**

With Workload Identity Federation (WIF), a client exchanges an identity provider's JWT for a short-lived Claude API access token. How the JWT reaches the client depends on the provider and on the tool.

**Which provider issues the token?** On AWS, Google Cloud or Kubernetes, the platform exposes a token within the workload's runtime through a local metadata endpoint or a projected file. With Okta, you write the fetching code: call Okta's token endpoint, take the JWT, and supply it as the identity token.

**Are you using an SDK?** Pass the Okta token to the option for your language.

| Language | Option |
|---|---|
| Python | `identity_token_provider` |
| TypeScript | `identityTokenProvider` |
| PHP | `identityProvider` |
| C# | `IdentityTokenProvider` |
| Go | `option.WithFederationTokenProvider()` |
| Java | `IdentityTokenConfig` |
| Rust | `.identity_token()` |

In Python the option is an argument of `WorkloadIdentityCredentials`. Here `fetch_okta_token` is your function that returns the Okta token as a string:

```python
import os
import anthropic
from anthropic import WorkloadIdentityCredentials

client = anthropic.Anthropic(
    credentials=WorkloadIdentityCredentials(
        identity_token_provider=fetch_okta_token,
        federation_rule_id=os.environ["ANTHROPIC_FEDERATION_RULE_ID"],
        organization_id=os.environ["ANTHROPIC_ORGANIZATION_ID"],
        service_account_id=os.environ["ANTHROPIC_SERVICE_ACCOUNT_ID"],
        workspace_id=os.environ.get("ANTHROPIC_WORKSPACE_ID"),
    ),
)
```

Requests then go through `client.messages.create(...)` in the ordinary way. Where the option takes a token provider, the SDK calls it as the Anthropic access token approaches expiry, so have it return a new Okta token each time.

**Are you using the `ant` CLI?** Write the Okta token to a file and set `ANTHROPIC_IDENTITY_TOKEN_FILE` to its path. The CLI reads the file anew for each exchange. In a long-running shell, refresh the file's contents on a timer.